**Q: Before launch day I'd like to vet our MCP connector server names against Claude Opus 5.6, instead of learning about problems from users. What's the procedure, and what do I edit if one fails? We're a C# shop.**

A: Short names made of ASCII letters, digits, hyphens and underscores can be skipped. For each of the others, send Claude Opus 5.6 a test request. A rejected name comes back as a 400 error that spells out the naming rules.

To fix it for new conversations, rename the server in two request fields: `McpServers` and `Tools` in C#. The JSON names are `mcp_servers` and `tools`; Java and PHP use `mcpServers`, and Go uses `MCPServers` and `Tools`. Conversations already running also need the name changed in their `mcp_tool_use` blocks.